**A task that failed, waited and then succeeded**

Imagine an eval task whose call to the Claude API fails, pauses before a retry and then goes through. The failed attempt and the pause both lengthen the real wait. Neither shows up in the number the eval runner scaffold stores, because its `latency_s` field leaves them out. Anyone cutting latency through an eval hill-climb who suspects retries in the slow tail needs a separate record of those waits and failures.